`dosageInstruction` is the array that expresses dosing in the sample FHIR R4 MedicationRequest from the `fhir-developer` skill of Anthropic's Claude for Healthcare plugin. Its entry contains `text`, a `timing.repeat` object with `frequency`, `period` and `periodUnit`, and `doseAndRate` with a `doseQuantity`. The drug in the same sample is coded with RxNorm, under the system `http://www.nlm.nih.gov/research/umls/rxnorm`.

```json
"dosageInstruction": [{
  "text": "Take 2 tablets every 6 hours as needed",
  "timing": {"repeat": {"frequency": 4, "period": 1, "periodUnit": "d"}},
  "doseAndRate": [{"doseQuantity": {"value": 2, "unit": "tablet"}}]
}]
```